A camping-gear rental company keeps all infrastructure files in Git, and a teammate has committed a YAML file pasted from Anthropic's documentation, ready for the next pipeline run. It is the seven-role CloudFormation template for a customer-held Amazon S3 bucket with Enterprise Frontier Safeguards (EFS).

That copy must not be deployed. It exists so that reviewers can read each role's full policy, and its trust policies contain a placeholder:

```yaml
aws:PrincipalOrgID: o-xxxxxxxxxx
```

The value `o-xxxxxxxxxx` stands in for Anthropic's AWS organization ID, which the roles check on each call that assumes them. The file to deploy is the one that the Claude Console gives, from the **Connect storage** dialog box, and it is deployed as it is. A search for `o-xxxxxxxxxx` tells the team whether a file in the repository is the reading copy.